A solo trademark lawyer needs a case to support one paragraph of a demand letter, and her research database comes back nearly empty. She wonders whether Claude will quietly fill the gap from memory. The cease-desist skill in Anthropic's ip-legal plugin, in the claude-for-legal repository, has a rule against that called "No silent supplement."

When a configured research tool returns few or no results for an authority the draft needs, the skill tells Claude to report what was found and stop. It is not to backfill from web search or model knowledge without asking. Instead Claude presents four options: broaden the query, try a different tool, accept web search with tags, or leave the placeholder in the draft. The lawyer makes the choice.